**Getting a download link for a Zoom data request file**

When an integration has the ID of a file from a data access request and needs the link to download it, the Zoom Accounts API provides a dedicated endpoint whose path ends in `/url`.

```http
GET https://api.zoom.us/v2/data_requests/files/{fileId}/url
```

In the endpoint inventory kept by the rest-api skill of the partner-built Zoom plugin (knowledge-work-plugins repository), this call has the summary "Get download link for data access request file" and the operation ID `DownloadfilesfromDataRequest`.